# How to write and start the MCP tunnels quickstart on Windows

MCP tunnels (research preview on Claude Platform) let Claude reach a private MCP server. On Windows, the Docker Compose quickstart creates its files in PowerShell with here-strings, which are multi-line string literals, piped to `Set-Content -NoNewline -Encoding ascii -Path <file>`.

**1. Write the proxy config.** Set `$env:TUNNEL_DOMAIN` to the domain shown for your tunnel in the Claude Console, and `$env:TUNNEL_TOKEN` to its token. The config uses the double-quoted form, `@"..."@`, and contains the domain variable:

```powershell
@"
listen_addr: ":8080"
tunnel_domain: $env:TUNNEL_DOMAIN
tls:
  cert_file: /data/tls.crt
  key_file: /data/tls.key
routes:
  echo: http://hello-mcp:9000
"@ | Set-Content -NoNewline -Encoding ascii -Path config/mcp-proxy.yaml
```

The file sets the listening port, the tunnel's domain, the certificate and key paths under `/data`, and one route named `echo`.

**2. Write the compose file.** `docker-compose.yaml`, which defines the `mcp-proxy`, `cloudflared` and `hello-mcp` services, goes in a single-quoted here-string, `@'...'@`, piped to the same command with `-Path docker-compose.yaml`.

**3. Start the stack and filter the logs.** PowerShell uses `Select-String` where macOS and Linux use `grep`:

```powershell
docker compose up -d
docker compose logs mcp-proxy | Select-String "route configured"
docker compose logs cloudflared | Select-String "Registered tunnel connection"
```

**4. Count the lines.** The proxy should report `route configured` once, for `echo`. The `cloudflared` log should show `Registered tunnel connection` four times. Startup takes a few seconds, so run the two log commands again if nothing prints.